Files reported as skipped after a rewind are expected behavior in the Claude Agent SDK for TypeScript from version 0.3.326, under two conditions. The sandbox has to be on, and the platform has to be macOS, Linux or WSL. In that situation some files stay exactly as they were, and the report marks them as skipped. The function whose behavior changed in this way was `rewindFiles()`.